A director at a logistics software firm notices that her engineers now finish features in days, yet the monthly reviews and weekly check-ins still run on the old calendar. She wonders whether those rituals were ever about anything except how long coding took.

Boris Cherny, creator of Claude Code at Anthropic, made a closely related point in his Office Hours interview with DoorDash co-founder and CTO Andy Fang. Cherny said the limiting factor used to be the speed of coding, and that this limited the speed of delivery. That constraint, in his account, dictated how teams were set up, why organizations needed process and org reviews, and the cadence of check-ins. Now that engineering is so fast, he said, "it kind of forces you to rethink all stuff." For the director, Cherny's view suggests revisiting team setup, reviews and check-ins together, since all were shaped by the old constraint.